**I assumed reminding the executor to call the advisor helps on any Claude model. Should I just turn it on everywhere?**

No, the effect depends on the executor. With the beta advisor tool in the Claude API, the executor is the model doing the task, and the mid-conversation nudge is a user message reminding it to consult the advisor model. Anthropic measured task pass rates with the nudge for three kinds of executor:

* **Claude Haiku 4.5:** pass rates went up by roughly 7 percentage points.
* **Sonnet executors:** there was no measurable change.
* **Opus executors:** pass rates dropped slightly.

Leave Opus executors un-nudged. If you choose to nudge a Sonnet executor, pay attention to timing, because an early reminder can prompt a call before the model has gathered context.